Before calling Claude Models on Google Cloud (Anthropic managed) from a project, you can confirm that its two required services are on. One is the API service, `claude.googleapis.com`, and the other is the Marketplace service, `anthropic-managed-claude.cloudpartnerservices.goog`. Both names should show up among the project's enabled services. The gcloud command that performs this check, with your project ID substituted for `my-project-id`, is:

```bash
gcloud services list --enabled --project=my-project-id
```